**Q: How do I answer "who can use this plugin?" for an arbitrary Claude Enterprise plugin? I see two different resources.**

Branch on the plugin's `owner.type`. When it is `organization`, access is set by installation settings, which you read at `GET /v1/organizations/plugins/{plugin_id}/installation_settings` and can set for the whole organization or for one group. When it is `user`, the plugin sits in one member's personal marketplace and access is set by shares, which you read at `GET /v1/organizations/plugins/{plugin_id}/shares`. Shares are read-only in the Plugins API. The member who owns the plugin is the only one who manages them, and that happens in claude.ai, so an automation can report on shares but cannot change them.